Self-hosting under Legacy ZDR is the only case in which this feature qualifies for zero data retention (ZDR); otherwise it is not eligible. Transcripts stay in place until their owner deletes them, because a session is a stateful resource. Three platforms offer the feature, each with beta status: Claude Models on Google Cloud (Anthropic managed), Claude Platform on AWS and the Claude API. The feature in question is vaults in Claude Managed Agents, which register an end user's third-party credentials for sessions to reference by ID.